The Cloud Storage audit log entry identifies the caller when Claude reads a bucket through a Claude Tag Google Cloud identity connection. The caller appears as the service account when the connection acts as one. Otherwise it appears as the federated identity with the agent's full subject, where an agent is Claude's identity in one Slack channel. The entry is available only if Data Access audit logs for Cloud Storage were enabled beforehand, since Google leaves them off by default.